On a Monday morning, a database administrator is asked by her director why last week's spending on databases jumped. She knows the day it happened but has no idea which service or deployment caused it.

Pelanor's cloud cost platform is built to handle this in conversation. Anthropic's case study gives the sample question “why did our database costs spike 40% last Tuesday?” and says Claude can answer by tracing the increase through specific microservices (the small services that make up an application), identifying the code changes that triggered it, and even finding the engineer responsible. Users can then go deeper with follow-up questions. This is possible because Pelanor maps infrastructure costs to business activities. Pelanor's platform began with Claude 3 Opus and later adopted releases including Claude 4 Opus.